Writing a newsletter about early-stage funding, Tomás wanted to get one detail right: was Anthropic's founder program brand new in October 2026, or had it existed already?

It had existed already. Anthropic launched Claude Startups, its program for founders building on Claude, earlier in 2026, and the October 6, 2026 announcement was an expansion of it. According to Anthropic, members in the first phase had received Claude credits and tools, connection to a community of builders, and access to ecosystem news and product features. Anthropic also said that many fast-growing AI-native companies had joined, and it described the October phase as opening the program up to more companies. Tomás could therefore report October 6 as the date of the expansion and place the launch earlier that year.